Content Quality Rule 11 of the S&P Global tear-sheet skill (GitHub repository anthropics/financial-services) says to rewrite every narrative section for the audience. It treats the company summary from S&P Capital IQ (CIQ) as "an input, not an output," and the summary must never be pasted verbatim into any tear sheet. The description should be concise and thesis-oriented for equity research, pitchbook prose for investment banking (IB), product-focused for Corp Dev, and plain language for Sales/BD.